The Models API is the Claude API endpoint that lists the available Claude models along with their details. It is read with a `GET` request on the base URL `https://api.anthropic.com`:

```
GET /v1/models
```

Code that needs to know which Claude models are available can ask this endpoint directly. The Models API is not one of the Claude API's beta APIs.